After finishing a task, a user of Anthropic's Legal Builder Hub plugin (`claude-for-legal` repository) can receive suggestions for related community skills based on recent work, either on request or via a hook; this comes from `/legal-builder-hub:related-skills-surfacer`. Before installing a skill, the user can have its design, failure modes and trust surface assessed against the Legal Skill Design Framework, along with a heuristic scan for prompt injection. That pre-install evaluation is run with `/legal-builder-hub:skills-qa [skill]`.